After a planning meeting, a warehouse shift supervisor is left with two pages of rough notes on the new loading procedure. He wants to check that his crew absorbed it, but he does not want to write questions and answer choices by hand.

The Kahoot! plugin in the Claude marketplace addresses this step. Its listing names three ways to supply material: upload a PDF, paste meeting notes, or describe an idea. From that input, the listing says, AI automatically generates a ready-to-play multiple-choice activity tailored to the user's needs. For the supervisor, pasting the notes is the direct route. If the procedure later arrives as a PDF, he could upload that file instead, and if he had nothing written down, he could describe what he wants the activity to cover.